The `disable_parallel_tool_use` field sits inside the `tool_choice` object of a Claude Messages API request and is not a top-level parameter. Parallel tool use, several tool calls in one response, is enabled by default in this API, and setting the field to true turns it off. In the Python SDK, the argument to `client.messages.create` looks like this:

```python
tool_choice={"type": "auto", "disable_parallel_tool_use": True},
```

With type `auto`, Claude then calls at most one tool per response and can still answer in plain text.